**Separating user-created skills from Anthropic-created skills**

Skills in the Claude API can be created by users or by Anthropic, and a listing can be narrowed to either group. The beta List Skills endpoint, `GET /v1/skills`, does this with its optional `source` query parameter. User-created skills are selected with `custom`, while Anthropic's own skills are selected with `anthropic`. A request for user-created skills alone looks like this:

```bash
curl "https://api.anthropic.com/v1/skills?source=custom" \
    -H 'anthropic-version: 2026-10-21' \
    -H "Authorization: Bearer $ANTHROPIC_API_KEY"
```